A contractor adding a hand-written public class to the Anthropic SDK for PHP cannot decide how to capitalize abbreviations and brand names inside her identifiers. REVIEW.md in anthropics/anthropic-sdk-php settles it, and a word in the wrong case is reported as Important.

For new hand-written public names, parameters and options in PascalCase and camelCase, an initialism (an abbreviation such as API or ID) must be in capitals, as in `APIKey` and `UserID`. The one exception is an initialism that starts a camelCase name. A product name that isn't an initialism keeps its own capitals, as in `GitLab`.

The rule does not cover everything she might write. A name, parameter or option that overrides or implements an existing one is exempt, and so is one that is the same option on another client.